A reviewer at an energy company approved a folder of instructions and scripts that Claude uses to build maintenance schedules. The folder went live a week later, after passing through several hands. The deployment engineer cannot tell whether the shipped files are the ones that were approved, or who made the last change.

The folder is an Agent Skill, and integrity verification for Skills on Claude Platform has two parts. The first is checksums: the team computes checksums of the Skill once it has been reviewed, then verifies them at deployment time. A mismatch reveals that the files differ from the reviewed ones.

The second is signed commits in the Skill repository, which ensure provenance, meaning where the changes came from. The engineer adds the checksum comparison to the deployment step and has contributors sign their commits in the Git repository that holds the Skill directories.